**We have stable and early-access marketplaces for a Claude Code plugin. I'd rather decide who gets which than leave it to each developer. Possible?**

It is, through an admin. Release channels in Claude Code are two marketplaces with different names, such as `stable-tools` and `latest-tools`, whose entries point at different refs of the same plugin. In the basic setup, each user adds the one they want. To assign channels by group instead, an admin gives every group the `extraKnownMarketplaces` entry that matches its channel. `extraKnownMarketplaces` is the setting admins use to register a marketplace for users, so your early-access group would receive the entry for `latest-tools` and everyone else the entry for `stable-tools`.